**Do MCP Apps show up in Code sessions when Claude Code itself connects the server?**

They do in Claude Desktop on 3P 19.9903.0 or later, for Code sessions on the device or in WSL. An MCP App is an interactive widget returned instead of a plain-text tool result. For servers that Claude Code connects itself, Claude Desktop displays the widget in a frame the app serves on its own, so `*.claudemcpcontent.com` isn't involved.

There are three exceptions. Code sessions on an SSH host never show these widgets. A HIPAA-ready organization managed from the Enterprise Admin Console doesn't get them either. And when `disableNonessentialServices` is `true`, the conversation shows the plain tool result.